**My export queue has a `claude_gen_file_...` ID that keeps returning 404. Drop it or keep it?**

Let the chat decide. For a generated file or an artifact version (`claude_artifact_version_...`), call the Compliance API's Get chat messages endpoint on the chat the ID came from, then take the first case that fits.

If the chat's `deleted_at` is populated, or a `claude_chat_deleted` activity names the chat, the content is gone and you should remove the ID from your queue.

Should the lookup itself return 404, troubleshoot it as a missing chat: hard-deleted, removed by retention, or outside your key's scope.

When the chat isn't deleted, compare your ID with the `generated_files` and `artifacts` arrays on its messages. A file that no longer appears there might have been deleted on its own.